**Markdown waypoints in the clinical-trial-protocol skill**

Markdown waypoints are the saved protocol files that Steps 2, 3 and 4 write in the clinical-trial-protocol skill from Anthropic's anthropics/healthcare repository:

```
Step 2: 02_protocol_foundation.md (Sections 1-6)
Step 3: 03_protocol_intervention.md (Sections 7-8)
Step 4: 04_protocol_operations.md (Sections 9-12)
Step 4: 02_protocol_draft.md (concatenated complete protocol)
```

These are human-readable protocol documents that users can edit directly. The individual section files are preserved for easier regeneration.